**I administer Claude Code for our company. Where does a skill go so that every user on our managed laptops has it?**

Use the enterprise location. An enterprise skill is a folder with a `SKILL.md` instruction file, placed inside Claude Code's managed settings directory at this relative path:

```text
.claude/skills/<skill-name>/SKILL.md
```

Claude Code loads it for all users on the machines where your organization deploys it. Its reach therefore follows your deployment: a machine that doesn't receive it won't load the skill from this location. That differs from a personal skill, which sits under one user's home directory in `~/.claude/skills/`, and from a project skill, which loads in sessions in the repository that holds it.